**`requireCoworkFullVmSandbox` and the iOS Simulator pane**

`requireCoworkFullVmSandbox` is a policy key that an organization can set. In Claude Code Desktop on macOS it disables two things at once: the iOS Simulator pane (the public beta view that streams a simulated device beside the conversation) and Claude's simulator tools. Both stay disabled until an administrator removes the key. While it's set, the pane shows "The simulator isn't available while the full VM sandbox is required."